**Same path on both sides of the colon. Change both?**

*Upgrading self-hosted Claude Managed Agents from 0.15.0 on Docker Compose. My mount is `/run/cma-onprem/extra:/run/cma-onprem/extra`.*

Change the second one only. A `volumes:` line gives the host path before the first colon and the container path after it. The new release uses `/run/cma-server/` inside containers, but your files on the host are still where they were:

```yaml
volumes:
  - /run/cma-onprem/extra:/run/cma-server/extra
```

If you rename the host path too, Docker mounts an empty directory. Handle `/etc/cma-onprem/` the same way: it becomes `/etc/cma-server/` after the colon and keeps its name before it. This applies to upgrades from 0.15.0 or earlier.